An environment that Tomás archived last month has vanished from the output of his cleanup script. He wants to look at its settings again, and he wonders whether the script has a bug.

The script is working correctly. The Claude API's beta List Environments endpoint, `GET /v1/environments`, omits archived environments unless the caller asks for them. The optional boolean query parameter `include_archived` controls this, and its default is false. Setting it to true adds archived environments to the response:

```bash
curl "https://api.anthropic.com/v1/environments?include_archived=true" \
    -H 'anthropic-version: 2026-10-21' \
    -H 'anthropic-beta: managed-agents-2026-04-01' \
    -H "Authorization: Bearer $ANTHROPIC_API_KEY"
```

Tomás can keep the plain request for everyday runs, where archived entries aren't wanted, and add the parameter whenever he needs them included.